**Skillfully's full-time conversion result**

Skillfully, a recruiting company whose job simulations run on Claude, identifies candidates on the basis of the skills they demonstrate in those simulations. According to Anthropic's Claude Platform case study of the company, candidates identified this way were 10x more likely to convert to full-time hires than candidates found through conventional resume-driven methods. The figure compares skills-based identification with traditional resume screening.